A podcast platform drafts show notes with Claude on Amazon Bedrock from a Python worker and a TypeScript web server. The team wants requests to go wherever capacity is free and is hunting for a client option to enable it.

The switch is in the model ID. Adding the `global.` prefix to the base ID selects a global endpoint on `bedrock-runtime`, which routes dynamically for maximum availability. In Python, with Claude Opus 4.6:

```python
from anthropic import AnthropicBedrock

client = AnthropicBedrock(aws_region="us-west-2")

message = client.messages.create(
    model="global.anthropic.claude-opus-4-6-v1",
    max_tokens=256,
    messages=[{"role": "user", "content": "Hello, world"}],
)
```

The TypeScript client comes from `@anthropic-ai/bedrock-sdk`:

```typescript
import AnthropicBedrock from "@anthropic-ai/bedrock-sdk";

const client = new AnthropicBedrock({
  awsRegion: "us-west-2"
});

const message = await client.messages.create({
  model: "global.anthropic.claude-opus-4-6-v1",
  max_tokens: 256,
  messages: [{ role: "user", content: "Hello, world" }]
});
```

Models numbered 4.6 or lower don't support API version `2026-10-21` on Bedrock, which the latest SDK sends by default. Install with `pip install -U "anthropic[bedrock]<2"` or `npm install @anthropic-ai/bedrock-sdk@0`.